Three teams at an event-photography marketplace report different headcounts for the same Anthropic organization. The PHP storefront, the Ruby payouts app and the Rust image pipeline each come up short of the real figure, and none of them logs an error.

All three read just one page from the Admin API, Claude Platform's interface for managing an organization. In PHP, `->getItems()` holds a single page; in Ruby, `.data` does; in Rust, `.await` on the list call returns one page. Complete results need each SDK's auto-paging method: `->pagingEachItem()` in PHP (0.55.0 and later), `.auto_paging_each` in Ruby, and `.auto_pager()` in Rust. The Ruby fix looks like this:

```ruby
client.beta.organization.users.list(limit: 10).auto_paging_each do |user|
  # ...
end
```

The Admin API is in SDK releases from August 26, 2026 on.